An operations analyst at a logistics firm has a stack of documents that her team normally puts through agents it has in Kolena. She would like to start that work from a conversation, see how far along it is, and read what comes back in the same place.

The Kolena plugin, listed in the Claude plugin marketplace, is described as doing these three things. From a conversation, it lets her run documents through her Kolena Agents, follow the processing, and read the results.

Access comes from her own account. The plugin uses her own Kolena sign-in and her own Kolena permissions, so those are what apply when she runs the documents. The listing is at https://claude.com/marketplace/plugins/kolena.